Several team leads at a logistics firm report on the same morning that they can no longer configure Claude in the Slack channels they used to handle. All of them hold the same role, which makes the helpdesk admin, Daniel, suspect a change to the role rather than to individual people.

He checks the Compliance API feed, `GET /v1/compliance/activities`, for `ccr_role_channel_assignment_deleted`. That activity is emitted when an org owner or admin removes the channel assignment row of an RBAC (role-based access control) role, and the role then reverts to granting zero channels. The record's `role_id` is the tagged ID of the affected role, and `previous_channel_count` is how many (team, channel) pairs it was assigned before deletion. The `actor` field tells Daniel whom to ask.